### Missing thinking block: bug or expected?

*My unit test asserts that every Claude API response includes reasoning, since I turned adaptive thinking on. It passes for one prompt and fails for "What year did the Berlin Wall fall?"*

The assertion is what's wrong. Adaptive thinking (`thinking` set to `{"type": "adaptive"}`) lets Claude determine whether to think, and a factual question can get no thinking block at all. Raising effort won't rescue the test, because no effort level guarantees a block. An earlier response proves nothing either, since the decision starts over on every request. Write code that handles responses with thinking blocks and without them. In Python, select blocks by type:

```python
for block in response.content:
    if block.type == "text":
        print(block.text)
```